One in-progress caption per speaker and `source` pair is what the Zoom plugin's React `LiveTranscription` component stores while Zoom Video SDK for Web transcription text is still changing. It achieves this with a keyed collection, building each key as `` `${userId}-${source}` ``, where `source` is either `'caption'` or `'translation'`. Finished captions are kept apart in a state array named `transcriptions`. The keyed collection is a `Map` of `TranscriptionEntry` caption records, created with `useState` and named `interimMap`.

```typescript
const [interimMap] = useState(new Map<string, TranscriptionEntry>());
```